**Why the app still calls `/v1/models` after you list models**

If Claude Desktop on third-party (3P) keeps asking your LLM gateway for `/v1/models` even though you supplied an explicit model list, check how the entries are written. The app skips that call only when all of the entries are full model IDs and `modelDiscoveryEnabled` isn't `true`. An entry that holds just a tier name can be resolved only through discovery, so a single one leaves discovery running. The entry to look for in `inferenceModels` is a bare tier alias like `sonnet`.